**Q: I keep running into "MCP-UI" while reading about MCP Apps. Is that just another name for it?**

They are different things. MCP Apps is the Model Context Protocol extension, proposed in SEP-1865 (created 2025-11-21), that lets servers deliver interactive user interfaces to hosts. MCP-UI is a community project that informed it. The proposal credited MCP-UI with demonstrating the viability and value of MCP apps built on UI resources, and described it as a community playground for the UI spec and SDK. MCP-UI developed the bi-directional communication model and three content types: HTML, external URL and remote DOM. Its adopters, as listed in the proposal, included hosts and providers such as Postman, HuggingFace, Shopify, Goose and ElevenLabs.